A product lead at a startup selling software to accountants has several language models to choose from and no clear standard for picking one. Thomson Reuters offers a concrete example of such a standard. Its CTO, Joel Hron, and his team evaluate a new large language model (LLM) by asking one question: can its work withstand the level of professional review that lawyers apply before relying on it? The bar comes from how the company's users behave, since its products serve professions that demand accuracy and precision. Hron came to the role through an acquisition. According to Anthropic's article of July 8, 2026, he joined Thomson Reuters four years earlier, when the company bought his startup, and has worked at the intersection of product, technology and strategy. He says AI has reshaped what it means to build software in that period.